**My workload's identity token: do I send it directly?**

*My workload already gets an identity token. Is that the value I use as the access token for a cURL call to the Claude Managed Agents sessions API? And what scope do I choose?*

The identity token is what you trade in, and the access token is what you get back. There are two steps:

1. Set up Workload Identity Federation with the default scope, `workspace:developer`.
2. Exchange your workload's identity token for an access token.

Put the resulting access token in `ANTHROPIC_AUTH_TOKEN` for your cURL request to the Managed Agents (beta) sessions API. Limit that variable to the shell where you run the request, because it takes precedence over your federation settings. The Claude API also accepts other credentials, such as an API key.